A hobbyist writing a chess-commentary bot in Rust has begun hand-coding HTTP requests to the Claude API, having guessed that official client libraries exist only for a couple of mainstream languages.

Anthropic publishes SDKs for eight languages, Rust among them. All the repositories are on GitHub under `github.com/anthropics/`, and the names follow one pattern:

| Language | Repository |
| --- | --- |
| Python | `anthropic-sdk-python` |
| TypeScript | `anthropic-sdk-typescript` |
| Java | `anthropic-sdk-java` |
| Go | `anthropic-sdk-go` |
| Ruby | `anthropic-sdk-ruby` |
| C# | `anthropic-sdk-csharp` |
| PHP | `anthropic-sdk-php` |
| Rust | `anthropic-sdk-rust` |

The chess bot's author can start at `https://github.com/anthropics/anthropic-sdk-rust` and drop the hand-written request code. The C# repository spells the language out as `csharp`. Each repository also ships runnable programs under `examples/`, which show the exact syntax for that language.